The `multiagent` argument of the Python SDK's agent creation call is where a Claude Managed Agents (beta) agent gets its advisor, a model it consults mid-turn:

```python
agent = client.beta.agents.create(
    name="Backend engineer",
    model="claude-sonnet-5",
    system="You implement backend features end to end. Consult the advisor before major backend design decisions.",
    multiagent={
        "type": "multiagent_20261001",
        "advisor": {"type": "enabled", "model": "claude-opus-5-6"},
    },
)
```

Because `subagents` and `workflows` are omitted, both stay enabled, and this agent can also delegate to inline agents and start workflow runs. Set each to `{"type": "disabled"}` to prevent that. Amazon Bedrock supports neither this type nor advisors.